"Confirm Lifecycle Order" is step 3 of the Video SDK React Native runbook in the partner-built Zoom plugin (anthropics/knowledge-work-plugins). It gives four stages for a Zoom Video SDK React Native app:

1. Initialize the SDK client/context and register event listeners.
2. Generate or fetch the session token from the backend.
3. Join the session and establish media streams.
4. Handle participant, media and control events during the active session.

The developer compares the app against this sequence before deep debugging.